# How to Read a Tunnel's Connector Token with curl

This procedure uses the Reveal Tunnel Token endpoint of the Claude API's Tunnels API, which is in research preview and may change without a deprecation period. It returns the connector token, the string used to run a tunnel.

**1. Set the tunnel ID.** The endpoint has a single path parameter, `tunnel_id`, a string of the form `tnl_...`. Put your tunnel's ID in the shell variable `TUNNEL_ID` and your key in `ANTHROPIC_API_KEY`.

**2. Choose the headers.** The endpoint lists three: `anthropic-version` (optional string), `anthropic-beta` (optional array of AnthropicBeta) and `anthropic-workspace-id` (optional string). Although `anthropic-beta` is typed as optional, the Tunnels API requires it with the value `mcp-tunnels-2026-06-22`, so always send it.

**3. Send an empty POST.**

```bash
curl https://api.anthropic.com/v1/tunnels/$TUNNEL_ID/reveal_token \
    -X POST \
    -H 'Content-Length: 0' \
    -H 'anthropic-version: 2026-10-21' \
    -H 'anthropic-beta: mcp-tunnels-2026-06-22' \
    -H "Authorization: Bearer $ANTHROPIC_API_KEY"
```

No request body is sent, which `Content-Length: 0` declares.

**4. Read the response.** A 200 response holds a `BetaTunnelToken` object with three fields, shown here with placeholder values:

```json
{
  "id": "id",
  "tunnel_token": "tunnel_token",
  "type": "tunnel_token"
}
```

The `type` field is always `"tunnel_token"`. The secret itself is in the `tunnel_token` field, which is the value that runs the tunnel. Treat it as a credential, with the same care that you give an API key.